A finance analyst has a scheduled task in the Claude tab that updates a budget tracker overnight. One morning she finds that the update step was skipped.

Her company runs Claude Desktop on 3P (third-party mode) and pushes the tracker's MCP server through `managedMcpServers`. That entry's `toolPolicy`, which sets approval by tool name, looks like this for the tracker's tools:

```json
"toolPolicy": {
  "update_*": "ask",
  "delete_*": "blocked"
}
```

Under `ask`, every call needs approval, and after two hours a scheduled task in the Claude tab skips unapproved calls. Nobody was there at night to approve. She can move the task to hours when she can respond, or ask the administrator to pre-approve the tool with `allow`. The value `blocked` works differently: it removes the tool, so there is nothing to approve.